Citations, Anthropic's built-in capability for having Claude reference the source passages behind its answers, was compared with custom implementations in Anthropic's internal evaluations. As reported in the announcement of June 23, 2025, the built-in citation capabilities outperformed most custom implementations and increased recall accuracy by up to 15%. That announcement listed the new Claude 3.5 Sonnet and Claude 3.5 Haiku as the models for which the feature was available.